**Q: Skills in the Runway Dev plugin: what do they cover?**

They cover how to use Runway's official SDKs and how to integrate five things: models, Model Routers, Recipes, Workflows and live avatars. The skills are the guidance portion of Runway Dev, a Claude marketplace plugin for developers adding video, image and audio generation to their apps through Runway's API.

The skills are distinct from the plugin's MCP connection. That connection links to your Runway Dev account so a coding agent can inspect available models and manage Model Router configurations and live-avatar resources. The skills, for their part, supply guidance for the integration work, such as using an official SDK or bringing a Workflow into your app.